Connecting AWS accounts, creating a backup policy, querying cloud-resource consumption, onboarding GCP accounts, and responding to ransomware findings are five separate jobs, and one Claude plugin has a skill for each. In that order, the skills are named aws-onboarding, backup-policy-creation, cost-explorer-query, gcp-onboarding, and ransomware-remediation. All five come with Eon, the Claude marketplace plugin for multi-cloud backup, recovery, inventory, and onboarding.